`Anthropic::Models::TextBlock` is the Ruby SDK class that marks text within a message's content. A script calling Claude in Amazon Bedrock on the `bedrock-mantle` endpoint filters `message.content` by that class with `grep`, takes the first match and prints it only when one exists. The client is `Anthropic::BedrockMantleClient`, loaded by `require "anthropic"`. The model below is Claude Opus 5.5.

```ruby
require "anthropic"

client = Anthropic::BedrockMantleClient.new(aws_region: "us-east-1")

message = client.messages.create(
  model: "anthropic.claude-opus-5-5",
  max_tokens: 1024,
  messages: [{role: "user", content: "Hello, Claude"}]
)

text_block = message.content.grep(Anthropic::Models::TextBlock).first
puts text_block.text if text_block
```